**Q: I assumed the `auto` permission policy in Claude Managed Agents meant tool calls always run without me. Why is my PHP session sitting there waiting?**

`auto` doesn't guarantee that. Under this policy a tool call can pause for your approval, which happens when `auto` reaches no determination. Your application answers the paused call from the loop that reads the session's event stream.

In the PHP SDK's beta API, a paused call arrives as an `agent.tool_use` or `agent.mcp_tool_use` event whose `evaluatedPermission` is `ask`. With `$stream` opened by `$client->beta->sessions->events->streamStream()`:

```php
foreach ($stream as $event) {
    if (in_array($event->type, ['agent.tool_use', 'agent.mcp_tool_use'], true)
        && $event->evaluatedPermission === 'ask') {
        // Paused for your decision: reply here
    }
}
```

Send your decision with `$client->beta->sessions->events->send()`. When nobody is watching the run, the answer should be `deny`.